**Q: If I have a commerce-evals case proving that my agent loads a skill, I believe I also need one proving that it sometimes doesn't. Is that correct?**

That is correct. One authoring rule in the commerce-evals skill, part of the commerce-builder plugin in anthropics/commerce-agents, reads "Every positive has a negative." For each case that asserts a component, a skill load, a gate, a disclosure, or a memory write, a case in the same niche asserts its absence. The case shape has keys for the absent side, including `skill_not_loaded`, `no_skill_load`, `no_ui`, and `memory_not_contains`. Refusals are paired too: a refusal case has a should-serve counterpart, in which the agent is expected to serve the request.